Drafting next quarter's budget, an engineer at a video-editing software company copies Anthropic's per-attempt coding costs for a lead agent with a cheaper helper. What do those numbers cover?

They come from Claude Managed Agents and its own multiagent orchestration, the `multiagent_20261001` type. Anthropic configured one predefined agent as the subagent (the helper) and turned off inline agents and dynamic workflows. From October 21 to 23, 2026, it ran 134 repository coding tasks, each graded pass or fail by tests the agent cannot see, with five attempts per task in each of three runs. Claude Opus 5.5 led and Claude Haiku 5.5 served as subagent.

The costs are token costs at list prices with 5-minute prompt caching, each request priced on its own prompt length. They exclude session runtime, so the engineer's budget must account for that separately.